**`file_id` in the Download File endpoint**

`file_id` is the single path parameter of Download File, the Claude API endpoint in the beta Files API that downloads a file's content. Its type is string, and its value is the ID of the File. Because it is a path parameter, it sits inside the URL itself, between `/v1/files/` and `/content`:

```
GET /v1/files/{file_id}/content
```